**The Anatomy of an Inbox Skill: A Case from Anthropic's Sales Inbox**

Repetitive questions were the problem that shaped the inbound setup John Albert described in August 2026. Albert, a business development rep at Anthropic, said that after he took over the company's sales inbox he spent around 5 hours per day replying manually to prospects, who frequently asked the same or similar things about the products. Much of that load now sits in skills and scheduled tasks in Claude, which prepare personalized emails as drafts for him to review and customize before sending.

The foundation is a sales knowledge base. It is a document that collects the questions the sales inbox receives most often, together with the team's best answers, and Claude reads it before drafting replies. Albert had Claude help create it by pointing it to the relevant sources of information. In the team's setup, Claude also checks the document continuously and flags anything potentially stale, which users can then validate.

Albert calls the inbox skill the heaviest workflow built on that document. Once an hour it scans a rep's inbox, identifies every thread the rep needs to answer, and drafts a reply. The rep reads the draft, edits it, and sends it.

Three components make up the skill:

1. **A thin system prompt.**
2. **The sales knowledge base**, which serves as context and supplies product facts.
3. **A profile of the rep's writing style.** Each rep creates a personal profile by using a voice skill, which reads through documents, messages, and emails that the rep has written.

The knowledge base belongs to the team, while the voice profile is customized for each rep.